# How to show a live thinking counter with the Claude API (beta)

A streaming app can tell its users how much Claude has reasoned so far by displaying an estimated token count. The feature is in beta.

**1. Send the beta header.** Add `thinking-token-count-2026-05-13` as a beta header on the streaming request. With it, `thinking_delta` events, the events that stream a thinking block's content, gain a field named `estimated_tokens`.

**2. Check the model and the `display` value.** The `display` setting chooses what thinking text the response shows. Claude Opus 5.6 and Claude Sonnet 5.6 send estimates whichever value is set. Every other model sends them for all values apart from `"summarized"`.

**3. Read the field from the delta.** An event with an estimate has this shape:

```sse
event: content_block_delta
data: {"type":"content_block_delta","index":0,"delta":{"type":"thinking_delta","thinking":"","estimated_tokens":150}}
```

Here the `thinking` string is empty and the estimate is 150.

**4. Accumulate.** The number is an increment: roughly how many reasoning tokens Claude produced since the previous estimate. Add each one to a counter. A `null` value means that this event carries no estimate, so skip it.

**5. Tolerate gaps.** Estimates follow no fixed schedule. A counter that stands still for a while is not evidence of a stalled response.

**6. Keep the counter out of cost reports.** The total is approximate. The response's `usage` holds the billed token counts, and that is the field to read for accounting.